The owner of a bicycle repair shop pulls a report in which the headline figure says one thing and the line items add up to another. She wants to know which one to believe.

The Small Business plugin from Anthropic sides with the line items. Its QuickBooks report traps file states one theme behind all seven traps it documents: a QuickBooks tool's convenience answer is not trustworthy when the rows say otherwise. A convenience answer is a ready-made result such as a `summary` object or a readiness flag.

The instruction to skills is direct: "Total the rows yourself, and believe the call that returned rows." One case in the file shows why. A profit-and-loss response had rows with `Expenses` totalling USD 984,590.63, while the summary in the same response read `totalExpenses: 0`.